**No preferred accounting system for small-business reports**

A business that keeps its books in Xero, MYOB, NetSuite or Zoho Books is on equal footing with one that uses QuickBooks: the connected ledger is the one the numbers come from, and all five count as peers. Every amount carries the currency code of the business. This is the approach of the report-builder skill in Anthropic's small-business plugin, which builds most of its reports around the accounting ledger and describes that ledger as their spine.